**I heard Anthropic reshuffled the Claude API usage tiers. Do I have to apply for something, and could our limits have shrunk?**

No on both counts. On June 26, 2026, Anthropic consolidated the usage tiers into three: Start, Build and Scale. No action was required, most organizations moved to a higher tier, and no organization received lower limits than before. The same change raised rate limits across the Claude API, bringing Claude Sonnet and Claude Haiku limits up to match Claude Opus at every usage tier. To see where your organization landed, open the Claude Console page at platform.claude.com/settings/limits, which showed the tier and the current limits.